Ingrid develops a compliance review app for engineering reports. Its automatic review flags issues one at a time, yet a human reviewer keeps finding contradictions that only appear when two distant parts of a report are read together.

Adaptive thinking, in which Claude decides dynamically when to reason before answering and how much, addresses this gap. In production it makes the difference between an agent that finds problems individually and one that connects them. With adaptive thinking toggled on for the auto-review call, the agent can reason across report sections. It can catch, for example, a wind load spec in section three that conflicts with the material spec elsewhere in the document. On Claude Opus 5, adaptive thinking is on by default, and in the Python SDK Ingrid can pass `thinking={"type": "adaptive", "display": "summarized"}` to see the reasoning in the response.